Whether an image for the Claude API needs a stated media type depends on how the Rust code supplies it. In the beta Anthropic Rust SDK, a web address is enough on its own, whereas raw bytes and base64 strings are paired with a format such as PNG. A file on disk is read with Tokio first:

```rust
let chart = tokio::fs::read("chart.png").await?;
let image = ImageBlockParam::from_bytes(chart, Base64ImageSourceMediaType::Png);
```

So `from_bytes()` and `from_base64()` take two arguments, and `ImageBlockParam::from_url()` takes one.